A freelance developer set an agent loose on a long data-entry job in a Mac app. Her bill grew faster than the number of steps, and she wanted to know why later turns cost more than early ones.

The README of the computer-use-best-practices quickstart, in Anthropic's claude-quickstarts GitHub repository, gives the arithmetic. A computer-use trajectory, meaning the running history of the agent's turns, picks up a screenshot on almost every turn. Each screenshot is roughly 1,500 input tokens. By turn 30 the images alone come to about 45k tokens, and that history is sent again, and paid for again, on every API call.

The quickstart keeps this under control with two mechanisms. Prompt caching lets the API serve the unchanged start of a request from cache. Image pruning limits how many old screenshots stay in the history.